**Q: First time calling the Claude Enterprise spend limit endpoints. What host do I hit, and how do I authenticate?**

Send requests to the base URL `https://api.anthropic.com` and pass an Admin API key in the `x-api-key` header on every request:

```bash
curl https://api.anthropic.com/v1/organizations/spend_limits/effective \
  -H "x-api-key: $ADMIN_API_KEY"
```

The key's scopes, the permissions attached to it, decide what it can call. All GET endpoints require `read:spend_limits`, while POST and DELETE endpoints require `write:spend_limits`. A key can hold one or both, so a script that reads limits and also changes them needs both. Don't share the key publicly or check it into source control.

The Claude Enterprise Admin API is in public beta and available to organizations on Enterprise plans with usage credits enabled.